Rafael wants to try company sign-in for Claude Code on one machine before his e-commerce team commits to it. Docker Compose suits a trial of the Claude apps gateway, the self-hosted service between Claude Code and the model provider. He builds his own container image around the `claude` binary and substitutes his registry and tag:

```yaml
services:
  gateway:
    image: registry.example.com/claude-gateway:<version>
    ports: ["8080:8080"]
    volumes: ["./gateway.yaml:/etc/claude/gateway.yaml:ro"]
    environment:
      OIDC_CLIENT_SECRET: ${OIDC_CLIENT_SECRET}
      GATEWAY_JWT_SECRET: ${GATEWAY_JWT_SECRET}
      GATEWAY_POSTGRES_URL: postgres://gw:pw@postgres/gateway
      AWS_ACCESS_KEY_ID: ${AWS_ACCESS_KEY_ID}
      AWS_SECRET_ACCESS_KEY: ${AWS_SECRET_ACCESS_KEY}
      AWS_SESSION_TOKEN: ${AWS_SESSION_TOKEN}
    depends_on:
      postgres:
        condition: service_healthy
  postgres:
    image: postgres:16-alpine
    environment: { POSTGRES_USER: gw, POSTGRES_PASSWORD: pw, POSTGRES_DB: gateway }
    healthcheck:
      test: ["CMD-SHELL", "pg_isready -U gw"]
      interval: 5s
    volumes: ["pgdata:/var/lib/postgresql/data"]
volumes: { pgdata: }
```

The config is mounted read-only at `/etc/claude/gateway.yaml`, port 8080 is published, and the gateway starts once Postgres is healthy. The three AWS variables, used for an Amazon Bedrock upstream, are for local testing only; in production he omits them and uses an instance role.